**Q: Our product launch is next month and my manager wants to know whether last quarter's Claude traffic came anywhere near our caps. Which API answers that?**

It takes two APIs, because each holds half of the answer. The Usage and Cost Analytics API gives you past usage, meaning what your organization actually consumed. The Rate Limits API gives you the configured limits, such as `requests_per_minute`, `input_tokens_per_minute` and `output_tokens_per_minute` for each rate limit group. Compare the first against the second, and the gap is your headroom.

When you line the numbers up, remember that several model versions can share one set of limits in a group; each model group's `models` list tells you which model IDs and aliases count against it. The Rate Limits API requires Admin API credentials.